**Q: I figured the more detail I put into an eval task, the better it gets. Can you really specify too much?**

You can. The eval-audit-and-sweep skill from Anthropic's "Picking the Right Model" workshop names a dual failure mode. An under-specified task has no clear success criterion, or leaves a required output, filename, format or target unstated. An over-specified task is effectively a step-by-step recipe that leaves nothing for the model to decide. For success criteria, the skill's test is whether two independent domain experts, shown the same model output, would agree on pass vs. fail. When criteria admit reasonable disagreement, as in "write a *good* summary", scores reflect grader opinion as much as model capability, and the task gets flagged.